**Q: Claude Code commands for Claude Design?**

There are two slash commands. The first lets you create, edit, and sync design projects while working directly in Claude Code:

```
/design
```

The second pulls your design system in from Claude Code to Claude Design:

```
/design-sync
```

A command isn't the only way to start. From a Claude Code session, either on desktop or in the terminal, you can ask Claude in plain words to turn your idea into a design. Claude Design is Anthropic's product for building an on-brand first version of a visual from a description, which you then refine.